# Authenticating to Zoom Scribe

The partner-built Zoom plugin in the anthropics/knowledge-work-plugins repository is a Claude plugin for planning, building and debugging Zoom integrations. Its Scribe skill documents how requests to the Zoom Scribe transcription API are authenticated: each one carries a Build-platform JWT (JSON Web Token) as a bearer token.

Three properties define the token. The signing algorithm is `HS256`. The issuer claim holds the Build-platform credential identifier used by the Scribe API. The expiration should be kept to one hour or less.

The skill's Node example builds such a token with the `jsrsasign` library:

```js
import { KJUR } from 'jsrsasign';

export function generateJWT(apiKey, apiSecret) {
  const iat = Math.round(Date.now() / 1000) - 30;
  const exp = iat + 60 * 60;
  return KJUR.jws.JWS.sign(
    'HS256',
    JSON.stringify({ alg: 'HS256', typ: 'JWT' }),
    JSON.stringify({ iss: apiKey, iat, exp }),
    apiSecret,
  );
}
```

Here `apiKey` becomes the `iss` claim and `apiSecret` is the signing secret. The value of `iat` is the current Unix time in seconds minus 30, and `exp` falls exactly one hour after `iat`.

Finding the two inputs can be confusing because, according to the skill, Zoom's docs currently label the credentials inconsistently across AI Services pages. Three labels appear: `API key` / `API secret`, `SDK key` / `SDK secret`, and `Build platform credentials`. For implementation, the skill says to treat all of them as the Build-platform JWT issuer/secret pair that signs Scribe requests. It also says to verify the exact labels in the current portal UI before shipping.